"y/y not available" is the wording an S&P Global earnings preview report must use when the API response lacks segment data for the prior-year quarter; Claude may not estimate or fabricate the missing figures. A year-over-year change needs that earlier quarter. Q3 2025, for example, is compared with Q3 2024, counted as the 5th quarter back, so 8 quarters of segment data are requested rather than 4. Both rules come from `earnings-preview-single`, a skill of the S&P Global plugin in the anthropics/financial-services GitHub repository.